**Can Inference hooks stop a file upload, and why haven't I seen one in testing?**

*I keep clicking Test connection and never get anything file-related.*

Yes, through file checks, which are in beta. For Claude Enterprise organizations using Inference hooks, uploading a file that a file check covers triggers a file frame, a request with `type: "file"`. Anthropic sends it before storing the file and before Claude receives it. It reaches the same AI security server endpoint as other frames, with matching headers and signature, and your one verdict settles that upload.

**Test connection** never produces a file frame, which explains what you're seeing. Your organization must also have **Check files** turned on, since only those organizations get file frames.